**Q: How long do conversations stick around in the new unified Claude experience? And does the clock start the day the chat is created?**

In the new unified Claude experience (Chat and Cowork unified, on Enterprise plans), a conversation is kept until the member deletes it, or according to your organization's custom data retention setting if you've set one. That setting is in Organization settings, has a minimum of 30 days, and governs conversations, projects, and artifacts.

The clock doesn't run from the creation date. The period is measured from the most recent activity in the conversation or in any cloud session that Claude started from it. A cloud session is the Anthropic-managed sandbox where Claude continues a conversation to run code or work with files, so recent activity there counts as well.